**If I edit my agent's prompt in Terraform, does it just overwrite the agent?**

*I figured a small tweak to `system` on my Managed Agents agent would be a quiet edit with no versioning involved. Is versioning something I trigger separately?*

No separate step is needed. With the Anthropic Terraform provider (beta), every change to an `anthropic_beta_agent` resource publishes a new server-side version of the agent. A reworded system prompt counts, and so does a different model ID or an adjusted tools list.

The resource exports `version` so that you can pin to a specific version. For an agent resource labeled `assistant`, you could surface it as an output:

```hcl
output "agent_version" {
  value = anthropic_beta_agent.assistant.version
}
```